A business school student is preparing a presentation on financial companies that have built AI into what they sell, and she wants one North American example where the model, the cloud and the product are all named. Brex fits. It is a financial platform that combines global corporate cards, spend management, banking and travel. According to Anthropic's customer case study, Brex is a medium-sized financial services company in North America that integrates AI capabilities directly into its core product offerings using Claude in Amazon Bedrock. The study lists Claude Platform as the product and AWS (Amazon Web Services) as the partner. Her slide can therefore name three parties: Brex builds the financial platform, Anthropic makes Claude, and AWS provides the Amazon Bedrock environment where Brex runs it.